**Resumable Messages: supported models**

Resumable Messages, a Claude Platform beta (header `resumption-2026-10-08`), supports 14 models:

- Fable: `claude-fable-5-2`, `claude-fable-5-1`, `claude-fable-5`
- Mythos: `claude-mythos-5-2`, `claude-mythos-5-1`, `claude-mythos-5`
- Opus: `claude-opus-5-6`, `claude-opus-5-5`, `claude-opus-5`, `claude-opus-4-8`
- Sonnet: `claude-sonnet-5-6`, `claude-sonnet-5-5`, `claude-sonnet-5`
- Haiku: `claude-haiku-5-5`

The only Haiku model on the list is `claude-haiku-5-5`, and `claude-opus-4-8` is the only one with a 4.x version number.